**Worked example: a contractor list from Xero**

The tax-season-organizer skill in Anthropic's small-business plugin has a year-end mode that collects contractor payments for 1099s. Its Connector Query Guide sets two Xero reads in a fixed order.

The first read is `get_1099_report_summary`. For a US organisation, Xero already computes the 1099 view, so one call returns the payees, their totals for the year and each contact's tax-ID status. Claude is told to treat the result as the candidate list and skip to the W-9 check, which looks at whether a W-9 form is on file. The guide's example shows shape only:

```
Xero 1099 summary, tax year 2025:
  Rivera Design Co        USD 14,200   tax ID on file
  M. Okafor               USD  2,850   no tax ID — collect W-9
  Northgate Electrical    USD    580   under threshold — near-threshold list
```

The Okafor line illustrates the W-9 signal. Xero's contact record holds a tax number field, and the skill reads an empty field as no W-9 on file. For every contact it captures the name, whether a tax ID is present, the total paid and the payment dates.

The second read, `get_bills`, is used when the summary is unavailable or to cross-check it. It runs with `include_line_items=true` and status `PAID`, grouped by `contact.name`, and it leaves out bills coded to goods, refunds and transfers.

Dates need care here, because the guide says 1099 totals go by payment date. A bill dated in December 2025 and paid in January 2026 would count toward 2026. Claude therefore reads the payment date from the bill's payments (or `fully_paid_on_date` where the connector exposes it), pulls bills from both calendar years around the boundary, and sums per contact by payment year.